Most runs of a product-sourcing agent for a furniture retailer are affordable, yet now and then one web search session on Claude Fable 5 costs several times the norm. The developer cares about those spikes more than the average.

An orchestrator setup, in which a lead model hands work to a worker model, trimmed such tails in Anthropic's test on 10 routine problems from the BrowseComp browsing benchmark. A Claude Fable 5 orchestrator with one Claude Sonnet 5 worker cost $12 USD per run at the 90th percentile, against $33 USD for Claude Fable 5 alone. Its most expensive run cost $42 USD against $84 USD, and that $84 USD solo run was also wrong. Delegated figures carry a band of about 20%.

For tasks Fable 5 already solves reliably, the developer should test the pairing and compare 90th-percentile and maximum cost per run alongside accuracy.